No pagination code is needed to walk through every rate limit override on a Claude workspace from Python: iterating over what the SDK returns requests additional pages whenever they exist.

```python
import anthropic

client = anthropic.Anthropic()

overrides = client.organization.workspaces.rate_limits.list(
    "wrkspc_01JwQvzr7rXLA5AGx3HKfFUJ"
)
for entry in overrides:
    for limit in entry.limits:
        print(f"{limit.type}: {limit.value}")
```

The call needs Admin API credentials, such as a Console Admin API key or an access token with the `org:admin` scope. Behind `client.organization.workspaces.rate_limits.list` is the Rate Limits API endpoint `/v1/organizations/workspaces/{workspace_id}/rate_limits`.